**Questions and answers: writing members for `browser_toolset_20260801`**

These answers apply to browser drivers built with the beta toolset helpers of the Anthropic TypeScript SDK. A member is one tool within the toolset.

**Which members exist?** The full set is `navigate`, `list_tabs`, `new_tab`, `switch_tab`, `close_tab`, `read_page`, `get_page_text`, `read_console`, `read_network`, `find`, `form_input`, `file_upload`, `scroll_to`, `screenshot`, `zoom`, `left_click`, `right_click`, `middle_click`, `double_click`, `triple_click`, `hover`, `left_click_drag`, `left_mouse_down`, `left_mouse_up`, `mouse_move`, `scroll`, `type`, `key`, `hold_key`, `wait` and `javascript_exec`.

**Does the method always share the member's name?** One differs: `type` is written as `type_`.

**What does an override look like?** The pattern is `protected override async <member>(ctx: BetaToolsetCallContext, input)`. Below, `this.backend` is the object that reaches the browser, and `Beta` is the namespace import of the generated types:

```ts
protected override async left_click(ctx: BetaToolsetCallContext, input: Beta.BetaBrowserLeftClickInput) {
  await this.backend.click(input.target, input.tab_id);
}
```

This example returns nothing. An example `navigate` returns `{ url, status, title }`, and an example `screenshot` returns `{ data }` with a base64 PNG.

**Where is a member's contract described?** Read the doc comment on its input type, which is named `BetaBrowser<Member>Input`.

**Is `input` always exactly what the model sent?** It is, with an exception for `file_upload`. That member, along with the developer's `confirm` check, gets the `paths` and `document_ids` that the developer's file policy returned.

**Where do the imports come from?** Take `BetaAbstractBrowserToolset20260801`, `BetaBrowserToolsetOptions` and `BetaToolsetCallContext` from `@anthropic-ai/sdk/helpers/beta/toolsets`. Generated types, `BetaBrowserNavigateInput` among them, live in `@anthropic-ai/sdk/resources/beta`.